# URL-based client identity in the Model Context Protocol

An OAuth authorization server has to know something about a client before it authorizes that client. The Model Context Protocol (MCP) had two ways of supplying that knowledge: pre-registration, done manually by client developers or users, and Dynamic Client Registration (DCR), in which a client sends its metadata to a register endpoint. SEP-991, created 2025-07-07 and now a Final proposal preserved as a historical record, added a third: the Client ID Metadata Document, a JSON description hosted at the HTTPS URL that serves as the client's `client_id`. The two older methods were left unchanged, and a server MAY support any combination of the three.

The proposal targets clients and servers with no pre-existing relationship. Pre-registration needs coordination between the parties, and DCR obliges the server to manage a registration database. With a metadata document, the URL acts as both identifier and trust anchor. The client publishes and the server consumes, with no coordination. Each server decides its own trust criteria without asking clients to change, and the URL is stable and auditable where DCR's IDs are ephemeral.

A server recognizes the mechanism by the shape of the identifier. On seeing a URL-formatted `client_id`, it SHOULD fetch the document. Two checks are mandatory: the document MUST contain a matching `client_id`, and redirect URIs MUST match those listed in it.

That second check has value because, in the proposal's account, HTTPS cryptographically binds the listed redirect URIs to the client's identity. The server can treat them as controlled by the client instead of supplied by an attacker, which prevents the redirect URI manipulation common with self-asserted registration. The binding has a limit: the documents alone cannot prevent impersonation through localhost URLs.